# Worked Example: Sending and Handling a "ping" over the Zoom Video SDK Web Command Channel

Suppose one browser participant in a Zoom Video SDK session wants to send a `ping` command over the command channel, the feature that carries custom messages between participants of a session. The code here comes from the Web example in the Zoom plugin of Anthropic's knowledge-work-plugins repository. In it, `cmdClient` is the object returned by `client.getCommandClient()` after the session is joined.

The sender wraps a type and its data in a JSON string:

```javascript
function sendCommand(cmdClient, type, data) {
    const message = JSON.stringify({ type, data });
    cmdClient.send(message);
}

function sendCommandToUser(cmdClient, userId, type, data) {
    const message = JSON.stringify({ type, data });
    cmdClient.send(message, userId);
}
```

Called with the message alone, `send` reaches every participant in the session. With a `userId` added, it reaches that one participant.

On the receiving side, the `command-channel-message` event fires when the command arrives. The content is in `payload.text`, which is a string, and the sender's numeric user ID is in `payload.senderId`.

```javascript
client.on('command-channel-message', (payload) => {
    try {
        const data = JSON.parse(payload.text);
        console.log('Command received:', data);
        handleCommand(data);
    } catch (e) {
        console.log('Raw command received:', payload.text);
    }
});

function handleCommand(data) {
    switch (data.type) {
        case 'ping':
            console.log('Received ping');
            break;
        case 'transfer':
            console.log('Transfer info:', data);
            break;
        default:
            console.log('Unknown command type:', data.type);
    }
}
```

A `ping` parses successfully, matches the first case and logs "Received ping". Text that is not valid JSON lands in the catch block and is logged raw. A type the switch does not recognize goes to the default case.

JSON is the format the example recommends for cross-platform use, since Web handles commands as JavaScript strings, Linux as UTF-8 `const char*` and Windows as wide `const wchar_t*`.